Zendesk MCP Bridge, the plugin that brings live Zendesk Support workflows into Claude, has an enrollment requirement. To use it, a user must enroll in the Zendesk Bridge Open EAP. Enrollment is done on the Zendesk side, from Zendesk Admin Center > AI > External AI. The plugin's marketplace listing links to an announcement at https://support.zendesk.com/hc/en-us/articles/11485591370650.